A developer may want code to find out the limits of Claude Opus 5.5, along with its capabilities, by asking Claude Platform directly and not depending on hard-coded values. That lookup can be done programmatically for Claude Opus 5.5, Anthropic's legacy Opus model. The interface that answers such queries is the Models API.